# Questions administrators ask about Claude Code server-managed settings

Server-managed settings are the Claude Code policy that Owners on Claude for Teams or Claude for Enterprise plans configure in the claude.ai console.

**Does our policy follow a developer who signs in to another organization?**
It doesn't. Delivery is limited to accounts in the managed organization.

**Our company owns the Claude Console API key. Does a session using it get our settings?**
No. The key belongs to a Console organization, which is distinct from your claude.ai Team or Enterprise organization, so that session is excluded.

**Can a repository switch our policy off?**
It can. When a repository's `.claude/settings.json` has an `env` block that sets `ANTHROPIC_API_KEY` to a Console organization's key, the session can stop applying the server-managed settings it already had, because that key doesn't receive them.

**How do we prevent that?**
Deploy `forceLoginMethod` or `forceLoginOrgUUID` through device management. With either in place, Claude Code refuses sessions that use `ANTHROPIC_API_KEY` when they start.

**Will a `ConfigChange` hook tell us when the server policy updates?**
No. These hooks are for logging edits to local settings files, `managed-settings.json` among them. Claude Code skips them when server-managed settings arrive or refresh, and when a registry policy or an MDM (mobile device management) profile changes.

**Can a hook veto a policy update?**
A hook has no power to block a `policy_settings` change.